**Two Claude Code migrations compared: Bun and Mike Krieger's TypeScript port**

Anthropic's July 16, 2026 article on large-scale code migrations with Claude Code profiles two projects run by its own staff.

**Who and what.** Jarred Sumner, co-founder of Bun and Member of Technical Staff at Anthropic, migrated Bun from Zig to Rust. Mike Krieger, co-lead of Anthropic Labs, migrated a Python codebase to TypeScript.

**Size and speed.** The Bun port produced a million lines of code in less than two weeks. Krieger's produced 165,000 lines of TypeScript over a weekend, with hundreds of agents, eight phase gates, and three adversarial review rounds.

**How behavior was checked.** Sumner could rely on a large test suite written in TypeScript, a third language apart from Zig and Rust; Anthropic cautions that this will not be the case for most projects. Before merge, 100% of Bun's existing test suite passed in CI. Krieger built a parity harness, a set of seven real-world scenarios, and treated any behavior change as a bug. His migration ended with a final parity check that diffed every command's output against the Python original.

**Token consumption.** Bun's migration used 5.9 billion uncached input tokens and 690 million output tokens, which comes to around $165,000 at API pricing. For Krieger's port, Anthropic gives a figure for the main portion only: 27 million tokens.

**After the merge.** The full test pass did not catch everything in Bun. Nineteen regressions surfaced after merge, and Anthropic reported that all had been fixed. The Rust port shipped inside Claude Code in June.